Jonas is designing a database table to mirror his team's Claude API environments for an inventory report, and he has been guessing column names.

The example 200 response of the beta Get Environment endpoint (`GET /v1/environments/{environment_id}`) shows ten top-level fields. With `config` emptied for brevity, it reads:

```json
{
  "id": "env_011CZkZ9X2dpNyB7HsEFoRfW",
  "archived_at": null,
  "config": {},
  "created_at": "2026-03-15T10:00:00Z",
  "description": "Python environment with data-analysis packages.",
  "metadata": {},
  "name": "python-data-analysis",
  "type": "environment",
  "updated_at": "2026-03-15T10:00:00Z",
  "scope": "organization"
}
```

The example `id` begins with `env_`, `type` is `"environment"` and `scope` is `"organization"`. Since `archived_at` is null here, Jonas makes that column nullable. In the full example, `config` is a nested object holding `networking`, `packages` and `type`.